Mei has a folder of skills that she wants Claude Code to treat as one named, shareable package. She has been guessing at a configuration file and isn't sure what to call it, where it goes, or which settings it accepts.

The file she needs is `plugin.json`, the manifest of a Claude Code plugin. It's a JSON file that names the plugin, and it sits in a `.claude-plugin/` folder inside the plugin's directory. For a plugin called `my-plugin`, she creates `my-plugin/.claude-plugin/plugin.json`:

```json
{
  "name": "my-plugin",
  "description": "Migrated from standalone configuration",
  "version": "1.0.0"
}
```

Her `skills/` directory belongs at the plugin root; inside `.claude-plugin/`, the plugin loads with its skills missing. For anything beyond these three fields, Mei should consult the Claude Code plugin manifest reference, which covers every `plugin.json` field, path rule, and directory.